Auto mode and bypass permissions mode change how Claude Desktop on third-party (3P) approves file uploads from a local Code session to the built-in browser, a feature of version 19.39161.0 or later. In both permission modes, most uploads from the session's folders proceed without the user's approval. A file from outside those folders is treated differently: uploading it needs the user's approval unless the safety classifier reviewed the upload and allowed it.